# Code review: an egress allowlist for Claude Desktop on 3P

**Goal of the change:** let Claude read public web pages in the Claude tab and install npm and PyPI packages. Devices run Claude Desktop on third-party (3P) 20.3155.0 or later.

**Proposed value of `allowedEgressHosts`:**

```json
["*"]
```

**Comment 1.** This allows all hosts with no sandbox filtering. Anything Claude reads, connector content included, could be sent to any public host. Reading pages only needs the entry for Web Fetch alone, Web Fetch being the built-in tool that retrieves a URL.

**Suggested value:**

```json
[
  { "host": "*", "tools": ["WebFetch"] },
  { "host": "$packageManagers", "surfaces": ["claude", "code"] },
  "none.invalid"
]
```

**Comment 2.** Object entries, supported from 20.3155.0, need `host` and at least one of `tools` or `surfaces`. In the first entry, `"tools": ["WebFetch"]` keeps those hosts closed to shell commands. It has no `surfaces`, so it applies in both the Claude tab and Code sessions, although it changes nothing in Code sessions because the list doesn't limit Web Fetch there.

**Comment 3.** The second entry omits `tools`, so GitHub and common package managers' sites open to shell commands and Web Fetch alike. Its `surfaces` names `"claude"` (the Claude tab) and `"code"` (Code sessions). `$packageManagers` includes `github.com`, and a listed host shared by many organizations is reachable from the shell with any account's credentials, so a command could send data to an outside account.

**Comment 4.** Without the last line, every entry is an object and the list doesn't limit the built-in browser. `"none.invalid"` matches no website and keeps the browser closed, provided `builtinBrowserAllowedDomains` stays empty.